**Input sign-off in a Claude app eval**

Input sign-off is the app owner's approval of the examples an eval will use on a Claude-powered application. The owner reads the actual inputs, not a summary, and confirms that they represent what the app really sees, that no obvious cases are missing, and that none are irrelevant. This approval is what makes the final score trusted. An eval built without it is technically runnable but practically ignored.